**Exercise: which edits does the harness-integrity gate catch?**

The eval scaffold used in `/claude-api hillclimb` includes a harness-integrity gate. The eval runner hashes a defined set of files and exits with code 2 when the result differs from the hash last recorded with `--approve-harness`. Predict the outcome for each edit made between two rounds, then read the right-hand column.

| Edit | Caught? |
|---|---|
| A line changes in the runner script | Yes, the runner hashes itself |
| The lockfile next to the runner changes | Yes |
| The lockfile in the directory the runner is run from changes | Yes |
| A grader file listed in `_state.json.harness_paths` changes | Yes |
| A helper file absent from `harness_paths` changes | No |
| A package inside `node_modules/` is modified | No |
| The interpreter or SDK version changes | No |

The three "No" rows show why the gate is classed as a change detector rather than a second security boundary. It also has no power over an agent that can already write anywhere the user can.

The boundary lies elsewhere. Ahead of unattended rounds, the user allows the exact runner command for the session so that no permission prompt halts an unwatched round. Everything that command executes then carries the user's standing approval, which makes the allowlist entry's scope the thing that contains an agent. Two practices follow: limit the entry to the single runner command, and pin the runner's dependencies with a lockfile and `npm ci`.